A team classifying thousands of support tickets through the Batches API does not have to give up schema-conforming JSON to do so. The same holds for an app that streams responses, one that counts tokens for its requests, or one that turns on extended thinking. Each of these four works alongside the Claude API's structured outputs, the feature set through `output_config.format` for response JSON and through `strict: true` for tool inputs.